An agent that repairs failing test suites tends to work quietly for long stretches. Its harness, the program that runs tools and returns their results, adds "the user hasn't heard from you in a while" after each batch. To stop the copies from stacking up, the developer deletes the old ones, which alters earlier messages that the prompt cache must match byte for byte.

The Messages API has a better fit: a turn-scoped system message, a kind of mid-conversation system message. It renders for a single turn and costs nothing afterward, and no entry has to be removed from the history.

Send each nudge as a turn-scoped system message following the batch of tool results and leave past ones where they are. The model, for example Claude Opus 5.6, receives only the newest copy. A reminder such as "request independent reads together" works the same way.